**Q: I figured Zoom's `phone_call_log:write:admin` unlocks a longer list of endpoints than `phone_call_log:write`. Does it?**

A: It doesn't. The Zoom plugin's classic OAuth scopes reference in `anthropics/knowledge-work-plugins` associates both scopes with the same two APIs: Delete a user's call log and Delete a user's call history. What differs is whose data each scope describes. `phone_call_log:write` reads "View and manage your call log information," which is the user's own. `phone_call_log:write:admin` reads "View and manage all users' call log information." An app choosing between these two classic scopes is therefore choosing between one user's call logs and all users' call logs, while the pair of listed delete APIs is identical.